**Background compaction on Amazon Bedrock**

Background compaction lets a conversation continue on its full history while a summary request runs. On Amazon Bedrock it is in beta through the Messages API, requires the `compact-2026-09-04` beta, and supports these models:

- Claude Fable 5.1 and Fable 5
- Claude Mythos 5.1 and Mythos 5
- Claude Opus 5.5, Opus 5, Opus 4.8, and Opus 4.7
- Claude Sonnet 5.5 and Sonnet 5
- Claude Haiku 5.5

Amazon Bedrock (bedrock-runtime) is a separate platform entry with a different model list.